**Q: Here's a case I hit all the time. A Roth conversion analysis comes up in a meeting, Zocks still shows it as unresolved, but the CRM task is resolved. What ends up in the `/pre-meeting` prep doc?**

One line, carrying the CRM's status. The `/pre-meeting` skill in the Claude for Financial Advisors plugin has a rule called "one item, one row." When an action item from the meeting-intelligence tool (for example Zocks) and a CRM task describe the same underlying thing, Claude is told to merge them into a single line and use the status from the CRM. The skill says never to list the item twice just because it showed up unresolved in the meeting-intelligence tool and resolved in the CRM.